The formatting reference of the 3-statement-model skill, in the model-builder plugin of Anthropic's anthropics/financial-services repository, names six rows on the Cash Flow Statement tab for bold formatting. They are Cash Generated from Operations Before Working Capital Changes, Total Working Capital Changes, Net Cash Generated from Operations, Net Cash Flow from Investing Activities, Net Cash Flow from Financing Activities and Closing Cash Balance. The list is non-exhaustive, so any other total, subtotal or summary row is also bolded.